**Is an "Enterprise Admin API key" a different thing from a "Compliance Access Key"? Both seem to start with `sk-ant-api01-`.**

They are the same key type. On Claude Platform, the prefix `sk-ant-api01-` marks an Enterprise Admin API key, which carries whichever scopes were selected when it was created. When such a key holds only Compliance API scopes, it is also called a Compliance Access Key.

The other prefix you may meet is `sk-ant-admin01-`, which marks a Console Admin API key. Its Compliance API scopes aren't selected; they depend on when the key was created. It reaches the Activity Feed if it was created while the Compliance API was on, and Safety Cases if it was created while the Safety Cases API was available.